# Review of a proposed host list for a Claude Tag custom connector

An admin setting up a Claude Tag connector, the credential Claude uses to call a tool from Slack, drafted these entries for **Allowed websites**, the list of hosts a credential may be sent to:

```text
*
api.*.example.com
*.example.com
api.anthropic.com
```

**`*`**: Remove it. The field does not accept a bare wildcard, since every credential is limited to specific hosts. If the aim is for Claude to reach any host through Agent Proxy without a credential, that is a different option, Allow all hosts.

**`api.*.example.com`**: The wildcard is in the wrong position. It works only as the leftmost label.

**`*.example.com`**: This form is valid. It matches subdomains at any depth, including `eu.api.example.com`, but it leaves out `example.com` itself. List that host separately if the credential has to go there.

**`api.anthropic.com`**: Delete it. A connector cannot be saved while the list holds an `anthropic.com`, `claude.ai`, or `claude.com` host.

The draft came with a note saying that a tight host list would keep Claude to one team's records. It won't. Host, path, and method restrictions govern the API endpoints Claude can call, while the records an endpoint returns are outside their control. Scope the connected account in the tool as well, and treat the restrictions as an addition to that.

If an entry needs changing after the save, choose **Edit** from the **⋮** menu on the credential's row in the connector page's **Access from** table. The credential's name is changed there too. Where the **Edit connection** dialog allows host changes, look for **Allowed hosts**.